**Q: I'm fairly new to MCP governance. What is a Community Moderator, and how would someone qualify?**

A Community Moderator is a trusted person who helps keep the Model Context Protocol community healthy, safe and welcoming. SEP-2148 (MCP Contributor Ladder, created 2026-01-15) defines it as a dedicated role focused on moderation and Code of Conduct enforcement rather than technical contribution.

To qualify, a candidate needs:

- at least Member status on the contributor ladder
- demonstrated good judgment and composure in community interactions
- an understanding of the MCP Code of Conduct and community guidelines
- the ability to handle sensitive situations with discretion and fairness

The candidate must also be sponsored by a Core Maintainer or a Lead Maintainer. Sponsorship from a Member or a regular Maintainer does not meet that condition.